So that no engineer would have to create an account or read through configurations, Stripe's developer infrastructure team handled setup centrally. Rules, tokens and authentication are configured in advance, and the software arrives pre-installed on everyone's laptop and development box. Team lead Scott MacVicar, quoted in Anthropic's customer case study, said the tool "just works out of the box." That tool is Claude Code, delivered through an internal distribution mechanism Stripe built.